An engineer at a property management company is setting up a Zoom app that will read tenants' maintenance emails and send replies. She wonders whether she can guess one broad mail permission and move on.

The Zoom plugin's Mail reference advises checking instead. That file is `references/mail.md` in the `rest-api` skill of the partner-built Zoom plugin for Claude, in the `anthropics/knowledge-work-plugins` repository. It says of the Zoom Mail API: "Scope names are defined per operation and frequently use granular scope names. Check the API Hub operation page for the exact scopes before implementation."

The reference's tables list methods, paths, summaries and operation IDs, with no scope column. She therefore notes the operations her app needs, such as `list_emails` and `send_email`, and looks up each one's page on the Zoom API Hub to get its exact scopes before she implements the calls.